A link preview bot for a community forum sometimes receives a mangled address from a pasted post. The developer wants the tool to tell Claude that the address is bad, and looks for an error class in the module that supplies `betaZodTool`, the helper that defines a tool from a Zod schema.

The class is `ToolError`, and the Anthropic TypeScript SDK exports it from a different beta module, `@anthropic-ai/sdk/resources/beta/messages`. Throw it inside the tool's `run` function:

```typescript
import { betaZodTool } from "@anthropic-ai/sdk/helpers/beta/zod";
import { ToolError } from "@anthropic-ai/sdk/resources/beta/messages";
import { z } from "zod";

const previewTool = betaZodTool({
  name: "preview_link",
  inputSchema: z.object({ url: z.string() }),
  description: "Fetch the title of a webpage",
  run: async (input) => {
    if (!isValidUrl(input.url)) {
      throw new ToolError(`Invalid URL: ${input.url}`);
    }
    return await fetchTitle(input.url);
  }
});
```

`isValidUrl` and `fetchTitle` are the app's own functions. The argument to `ToolError` must be a string or text blocks, because the Claude API rejects error results holding anything else.